The host `fastapi.prod.aws.mailopoly.com` is the address reached by one of the two items included in an email plugin from the Claude marketplace on claude.com. That item is a connection carrying the same name as the plugin, and the second item is a component called `connect-mailopoly`. Both appear under "What's included" for the Mailopoly plugin.